The network at a shipyard's design office lets inference requests through to the company's model provider but cannot reach the address that lists available models. The network administrator wants the Claude app to stop relying on that list.

Claude Desktop on 3P fills its model picker from the provider at launch through the boolean key `modelDiscoveryEnabled` (since version 1.8089.0), which counts as on when unset. When the network cannot reach the inference provider's model-list endpoint, the key should be turned off.

Turning it off makes `inferenceModels`, the key that lists the picker's models, required. Its entries must be full model IDs, because tier aliases such as `sonnet` need discovery. On Bedrock, for example, the administrator's `inferenceModels` value uses an inference-profile ID:

```json
["us.anthropic.claude-sonnet-5"]
```